Two teams that need separate access to Claude Models on Google Cloud (Anthropic managed) need two Google Cloud projects, one per team. Adding a workspace for each team inside a shared project doesn't separate them, because a permission given to one person reaches all workspaces in the project. The cause is the level at which access is assigned: Google Cloud IAM roles for this offering are granted on the project.